**How to delete a Plugin with curl through the Plugins API**

These steps permanently remove a Plugin from a Claude Enterprise organization by calling the Delete Plugin endpoint of the Claude API. The Plugins API is not offered to Claude Platform (Claude Console) organizations or to those with HIPAA readiness enabled, and the endpoint deletes only Plugins in a `manual` marketplace.

1. Put an Admin API key that has the `write:plugins` scope in `ANTHROPIC_API_KEY`. That is the credential this endpoint accepts.

2. Set `PLUGIN_ID` to the ID of the Plugin. It fills `plugin_id`, the only path parameter, which is a string with the prefix `plugin_`.

3. Choose the headers. The endpoint accepts `anthropic-beta: ce-plugins-2026-09-01` but does not require it. If you leave the beta header out, you must send `anthropic-version`, as the command below does.

4. Send the request:

```bash
curl https://api.anthropic.com/v1/organizations/plugins/$PLUGIN_ID \
    -X DELETE \
    -H 'anthropic-version: 2026-10-21' \
    -H "Authorization: Bearer $ANTHROPIC_API_KEY"
```

5. Check the reply. Success is HTTP 200 with a `BetaDeletedPlugin` object in the body, such as this one:

```json
{
  "id": "plugin_01JyHfbRkZvD1gW7oTqXc3Ne",
  "plugin_id": "plugin_01JyHfbRkZvD1gW7oTqXc3Ne",
  "type": "plugin_deleted"
}
```

In this example `id` and `plugin_id` hold the same Plugin ID, and `type` is `plugin_deleted`. Confirm the ID before step 4, because the Plugin and all of its versions are gone for good once the call succeeds.